An old laptop in Priyanka's study stays on so she can start Claude Code sessions on it from her phone. She tends to open new ones and forget the earlier ones, and she wants a ceiling so that only a handful run at once.

The server mode of Claude Code's Remote Control has a flag for that. `claude remote-control` waits for remote connections, and `--capacity <N>` sets the maximum number of concurrent sessions. The default is 32. To allow four:

```bash
claude remote-control --capacity 4
```

The flag cannot be used with `--spawn=session`, the single-session mode that serves exactly one session and rejects additional connections. It also can't accompany `--continue` or `--session-id`, which bring back an earlier session. Priyanka signs in through claude.ai on a Pro plan; Max, Ultra, Team, and Enterprise also qualify, while API keys do not.